**Publishing trial results under Anthropic's clinical-trial-protocol skill**

A protocol drafted with Anthropic's clinical-trial-protocol skill (anthropics/healthcare on GitHub) includes a publication policy that settles who may be an author, when results appear and what the sponsor may review. The draft is preliminary and carries no FDA or IRB approval.

Authorship follows four criteria of the International Committee of Medical Journal Editors (ICMJE). An author makes substantial contributions to conception or design, or to the acquisition, analysis or interpretation of data. The author also drafts the manuscript or revises it critically for intellectual content, gives final approval of the version to be published, and agrees to be accountable for all aspects. Investigators and key contributors are eligible, and sponsor representatives may be co-authors if they meet the ICMJE criteria. Disputes over authorship are resolved by the steering committee or the principal investigator.

The primary manuscript is targeted within 12 months of study completion. Oral or poster presentations at scientific meetings also carry the results, and exploratory and subgroup analyses appear in secondary manuscripts.

The sponsor reviews the manuscript to ensure accuracy and to protect confidential information. The skill leaves the length of the review period to be specified and offers 30-60 days as an example. The sponsor may request delays for patent filing or confidentiality.

Registry reporting has its own deadline. Where 42 CFR Part 11 applies, results are posted to ClinicalTrials.gov within 1 year of the primary completion date, and they include participant flow, baseline characteristics, primary and secondary outcome measures, and adverse events.